`AnthropicInferenceAccess` names five inference and batch actions explicitly on Claude Platform on AWS: `CreateInference`, `CountTokens`, `CreateBatchInference`, `CancelBatchInference` and `DeleteBatchInference`. Alongside them, this AWS managed IAM policy holds `Get*`, `List*` and `CallWithBearerToken`. It gives no permission to create or delete files or to mutate workspaces. Management of skills, user profiles, encryption keys and telemetry destinations is also excluded.